**Q: I'm new to Claude Code plugins and want to automate a few checks. Does Anthropic publish ready-made hook examples I can copy from?**

Yes. Anthropic's GitHub repository `anthropics/claude-plugins-official` contains the plugin-dev plugin, also called the Plugin Development Toolkit. Its hook-development skill, which covers event-driven automation, includes a reference file at `plugins/plugin-dev/skills/hook-development/references/patterns.md`, titled "Common Hook Patterns". The file describes its contents as common, proven patterns for implementing Claude Code hooks and suggests using them as starting points for typical use cases.

The patterns include security validation, test enforcement, context loading, notification logging, MCP (Model Context Protocol) tool monitoring, build verification, permission confirmation and code quality checks. Each of these comes with a JSON configuration and a "Use for" line, and some also come with an example shell script.